Gift cards and precious metals count as cash-equivalent items, and a shopper asking Claude about rewards on goods of that kind has reached the edge of what one shopping plugin covers. Cash-equivalent items are outside the intended use of Paybooc, the plugin in the Claude marketplace that otherwise suggests reward links to partner online stores.